An analyst drafting a budget memo in Claude Desktop on Claude for Government asks her IT lead whether someone at Anthropic could read the conversation later. The IT lead can answer no. Chat transcripts are stored on the analyst's own workstation. Her messages reach the model as inference requests, which pass through the Claude for Government service to the model endpoint. The service does not log request or response bodies and does not retain the requests; it records only per-request metadata.

One route off the device is controlled by the agency. If an administrator selects content categories under **Telemetry content capture** on the Config page, Claude Desktop also sends that prompt, response, and tool content to the agency's own OpenTelemetry collector, never to Anthropic. This answer covers Claude Desktop; conversations from Claude for Government Web are a separate case.